# Code review: sandbox chart values for Amazon EKS

A pull request moves a self-hosted Claude Managed Agents install to Amazon EKS. This excerpt of `cma-values.yaml` is under review:

```yaml
platform: generic
dispatcher:
  retentionDays: 2
```

The description says that sessions can wait up to 4 days for a message and that the longest outage so far lasted 1 day.

**On `platform`.** Change this to `eks`. The value `generic` is meant for clusters that are neither GKE, EKS nor AKS (`aks`). I suggest starting from the complete EKS file in the release archive's `kubernetes/chart/examples/` folder. Note that it deletes a session's files after 7 idle days.

**On the cluster itself.** Please confirm that the upstream Agent Sandbox controller is installed with its extensions and that the network plugin enforces NetworkPolicy. The node group for sandbox pods needs gVisor's `runsc` registered in containerd under the handler name `runsc`, which the chart uses when it registers the `gvisor` RuntimeClass. Those nodes also need the label `cma.anthropic.com/sandbox-node=true` and the taint `cma.anthropic.com/sandbox-node=true:NoSchedule`.

**On `retentionDays`.** This value lets the dispatcher, which assigns sandbox pods to sessions, delete an unarchived session's volume after its sandbox has been stopped that many days. The default `0` turns that off. At 2, a session waiting 4 days could resume with nothing in `/workspace` except new repository clones. The number should be larger than the longest wait plus the longest outage, so above 5 here.

```yaml
platform: eks
dispatcher:
  retentionDays: 7
```

**Two caveats.** Stopped days that precede the setting count as well, so wherever older stopped sandboxes exist, deletion can begin about 5 minutes after applying it. The setting is also no deadline, as the dispatcher may hold a volume longer. Archive any session whose files have to be removed.